Encryption key events are one of two subscriptions, along with customer-owned storage events, that a platform on Claude Platform can use to learn of a key or bucket failure for an Enterprise Frontier Safeguards (EFS) customer. They add to the email that Anthropic usually sends the platform's organization. Once a failure is known, recovery is the same as for any failed key or failed bucket.